**Q: I set `disableAutoUpdates` to `true`, yet our Linux machines got a newer Claude Desktop anyway. I thought that key covered everything?**

It doesn't cover `apt`. Installing the standard `claude-desktop` package on Linux adds Anthropic's apt repository. From then on, `apt upgrade` installs new versions of Claude Desktop from `downloads.claude.ai`, and so do unattended upgrades on devices that have them turned on. The value of `disableAutoUpdates` in your third-party (3P) managed configuration has no effect on either path.

The offline package for Linux doesn't add the repository. Switching to it isn't enough on its own, though: if a device had the standard package earlier, you need to remove the repository that the standard package added.